A team lead, Mateus, commits a proxy address to his repository so every teammate uses it. A new hire clones the repository, opens Claude Code, and asks when the address starts being used.

The value lives in the `env` block of project settings, `.claude/settings.json`. Claude Code treats this file and local settings, `.claude/settings.local.json`, the same way: it applies their `env` values after the person trusts the workspace. For the new hire, that means after accepting the trust dialog.

The team's scripted runs behave differently. In `-p` mode, which is non-interactive, Claude Code skips the trust dialog and applies project and local `env` values at startup.

Later edits don't need a restart in a running local session. When a saved change alters the merged `env`, the session reapplies the values. Variables that project and local settings aren't allowed to set are still dropped.